SSO enforcement, meaning that single sign-on is required for a Claude Team or Enterprise organization or a Claude Console organization, carries a login risk. Users who are not correctly assigned to the Anthropic app in the company's Identity Provider (IdP) might be unable to log in once it is in effect. With SSO required, "Continue with SSO" is the option users must take, so the app assignment in the IdP matters for each person who needs access.